**`Shader` element (Claude Code mods)**

`Shader` is an element that a Claude Code mod (a plugin whose hooks can draw interface) uses to animate a backdrop, the picture behind the conversation in the Desktop app's Code tab. It wraps one `Svg` child and names a shader file, which is code that computes each pixel's color on the GPU. The app paints the shader's output on top of the `Svg`, so the backdrop can move and follow the user's pointer. `Shader` needs Claude Code v2.1.326 or later in the Code tab. The terminal doesn't draw backdrops.

```javascript
Shader({
  module: './glow.ts',
  values: { warm },
  children: [Svg({ source: STILL, alt: 'A dark blue background' })],
})
```

Here `STILL` is a string of SVG markup and `warm` is a number the mod tracks.